# The life of a credential on a self-hosted Claude Managed Agents server

Follow one OAuth credential, used by an agent to reach an outside service, from creation to removal.

**Storage.** The credential goes into a vault. Its secret is kept in the server's database unless the optional secret manager feature is set up. With that feature, which the hosted service doesn't offer, the secrets of new vault credentials go to your own secret manager.

**Use.** The receiver of the agent's MCP calls may also want to know which agent is calling. Agent tokens, another self-hosted option, attach a short-lived, signed token to those calls so that the receiver can verify the caller. A separate option, single sign-on, accepts tokens from your OpenID Connect identity provider and assigns roles by group, and the server API key goes on working alongside it.

**Refresh.** An OAuth token expires. The server can refresh it only if you allowed the host of the token endpoint. Otherwise, the agent's access ends at expiry.

**Removal.** On the hosted service, archiving a vault or credential purges its secrets. Your server gives no such guarantee when a secret manager is involved, for two reasons:

1. Deletion in the secret manager can fail while the archive or delete request still succeeds. Search the server's log for a failed removal with the credential's ID, and delete that secret by hand.
2. The secret manager may keep what it deleted. AWS Secrets Manager and Azure Key Vault both let a deleted secret be recovered until its recovery period ends.